**A new channel that the boundary rules don't know**

At a news publisher, Claude reads from Google Cloud without trouble in the editors' Slack channel. Sofia, the systems administrator, adds Claude to the sports desk's channel, and there Google's boundary refuses it.

Each Slack channel has its own Claude Tag agent, meaning Claude's identity in that one channel. In VPC Service Controls ingress rules for a Claude Tag Google Cloud identity connection, the federated identity is entered as the same `principal://` or `principalSet://` member that was granted access. Sofia's rule names individual agents, and a rule like that must be updated whenever an agent is added or an agent's ID changes.

She updates the ingress rule to include the new agent, using the same member form as its access grant. The perimeter change can take up to 30 minutes to take effect.